A team that wants Claude to look up employee records, handle time off, run HR reports, follow hiring, or keep goals moving can do so by connecting its BambooHR account. The connection is offered through the BambooHR listing in the Claude marketplace, found at claude.com/marketplace/plugins/bamboohr. Once it is in place, those people-related tasks can be requested from Claude directly.